What a developer needs determines which of the five Claude Platform learning resources to open. For the meaning of a key term or concept, the Glossary fits. In-depth guidance on building a common use case for production comes from the use case guides. Code samples to replicate are in the Claude Cookbook, and lessons taken step by step are in Courses. Someone who wants a deployable application built with the Claude API turns to Quickstarts.